**`CLAUDE_CODE_FULL_SIGN_IN_LINK`**

`CLAUDE_CODE_FULL_SIGN_IN_LINK` is an environment variable that makes Claude Code print the full login URL when its value is `1`. Two situations call for it: a short login URL shows an error, or a script of yours reads values from the URL. Set it in your shell or in your user settings. The variable requires Claude Code v2.1.330 or later.

```bash
export CLAUDE_CODE_FULL_SIGN_IN_LINK=1
claude
```